A student opens a session on a shared lab computer, pastes in an IMO problem, and has no idea which model is running behind it. The settings for solvers and verifiers depend on that, so she wonders which ones apply. She is using the math-olympiad plugin for Claude Code, from the anthropics/claude-plugins-official repository.

The plugin's `model_tier_defaults.md` covers this case. If the orchestrating session, the one coordinating the solvers and verifiers, doesn't know which model it is, it should default to the Sonnet configuration, which the file calls balanced: 6 parallel solvers and 5 verifiers needing 4 confirms or 2 refutes. The file also offers what it calls a reasonable heuristic for finding the tier: ask the model to self-identify in its first response, then match against `haiku`, `sonnet` or `opus` in the output.